**Q: I've connected my email to Claude to find someone to review a draft. Should I just have it pick my most frequent contacts?**

Frequency is the wrong signal. Claude Academy's "phone a friend" example prompt, which has Claude search connected email for suitable reviewers, gives this instruction:

```text
Prefer people who know the subject and will push back over people I simply email a lot.
```

It points Claude to four kinds of candidates: people you have gone back and forth with on the topic, people who get copied on it, people who have answered your questions about it, and people who own the decision the work feeds into. Claude then proposes 2–4 names with a one-line reason for each, and you reach out yourself.